Booking requests at a small travel startup pass through an agent that checks hotel availability on a partner server. When the partner stops answering, the lookup fails roughly sixty seconds later. The developer searches his own code for that number and finds nothing.

He built the self-hosted worker for Claude Managed Agents (beta) with the TypeScript SDK. A worker claims sessions and runs them on his own infrastructure, and this one calls the availability service as a wrapped MCP server. He never set a timeout on the MCP client, so a hung call ends only at the backstop. For TypeScript, the backstop is the MCP SDK's default request timeout, which fires after about a minute. At that point the call becomes an error tool result. The figure comes from the MCP SDK's default, which explains why his code doesn't contain it. A timeout on the MCP client is where he controls the wait.